**Signing in to Claude Enterprise and landing on settings instead of chat**

Some Claude Enterprise members arrive at their settings page after sign-in and have no chat interface. They can still reach Cowork or Claude Code, either from that page or through those products' apps, provided their custom role grants them. The cause is a custom role that doesn't grant chat access. Since every custom role starts with the chat capability on, this situation arises only when someone has turned chat off for the role.